**Q: Our security team wants to know how locked down the MCP Tunnels containers are if we use Docker Compose. What's in place by default?**

The reference Docker Compose deployment of MCP Tunnels (private beta, for connecting Claude to MCP servers in a private network) applies five measures: non-root execution as UID 65532, a read-only filesystem, no privilege escalation, all Linux capabilities dropped, and images pinned by SHA256 digest. On the `mcp-gateway` service, the runtime settings look like this:

```yaml
user: "65532:65532"
read_only: true
security_opt:
  - no-new-privileges:true
cap_drop:
  - ALL
stop_grace_period: 30s
```

Keep `stop_grace_period` equal to `shutdown_timeout` in the MCP Gateway config, which is the time the gateway waits for in-flight requests during a graceful shutdown. This is a reference deployment, so adapting it to your organization's security requirements remains your responsibility.